To keep a custom tool call open or to close it, an application on the Messages API has only the conversation to work with, because the API reads a call's state from nowhere else. With async tools (Claude Opus 4.8 and newer models), the choice is made for each `tool_result` block. A block that leaves the call open is called a running result, and one that ends it is called a final result. What separates them is `status`: only `status: "running"` keeps the call open.

```json
[
  { "type": "tool_result", "tool_use_id": "toolu_07", "content": "Job started.", "status": "running" },
  { "type": "tool_result", "tool_use_id": "toolu_08", "content": "Job finished." }
]
```

Here `toolu_07` stays open and `toolu_08` ends.